**Evidence from Google's side**

Ingrid looks after the analytics projects at a renewable energy company. Claude can't sign in to their Google project, and its error doesn't say which check failed.

The connection is a Google Cloud identity set up through Claude Tag's **Federated agent access**. If no troubleshooting entry resolves the problem, Ingrid contacts her Anthropic account team and includes the Google Cloud audit log entry, but never a token itself.

In Cloud Audit Logs, the Security Token Service API entry covers the token exchange, and the IAM Service Account Credentials API entry covers impersonation if she named a service account. Both are Data Access audit logs, which Google keeps off by default. Google doesn't log every refused exchange, so a missing entry doesn't mean the token wasn't issued. Her report also gives the organization name, channel, time with time zone, and Claude's error text.